On April 8, 2026, developers on the Claude Platform gained access to a public beta of a new way to run agents in the cloud on Anthropic's infrastructure. The launch was a public beta, and a few of its features, such as multi-agent coordination, were limited further to a research preview with access by request. Anthropic named the product Claude Managed Agents.